**Q: Students submit essays to our tutoring app, and now and then someone sends a whole thesis. I'd rather not reject it outright. What are my options before it reaches Claude?**

Put a gate at ingestion, the point where the submission enters your system. Send the text to the Claude API's token-counting endpoint first, and decide what to do based on the count. Submissions within your limit go through as usual. Oversize ones have three routes that avoid a flat rejection: truncate the text, summarize it, or route the payload to the Files API instead of placing it inline. The order matters: count first, then act, so an unbounded input never sets your spend for you. One limit of the endpoint is that it rejects server tools, so leave those out of the counting request.